**Q: There's a CA on our Claude Enterprise MCP tunnel's Certificates list that nobody recognizes. If the Owner revokes it, we're done, right?**

Not necessarily. Start by working with an Owner through the procedure for revoking an unused certificate. That procedure first rules out an innocent explanation: the entry may be an old certificate authority (CA) that one of your installs still serves.

If the CA is still unexplained after that check, also follow the procedure for responding to a compromised MCP tunnel. This applies even when the Owner has already revoked the CA. Keep in mind that anyone holding a setup token can add a CA until the token is revoked or expires, and revoking the token leaves that CA in place.